Two engineers at a solar installer disagree about their site-survey agent, which handles brief notes well and fails on full reports. One blames the relay for holding data back. The other blames short timeouts. Their server is self-hosted Claude Managed Agents, and the relay is its model gateway.

Either could be right, and one question settles it: do the replies stream? They do unless the server uses the `gateway` provider with its `streaming` setting off. That setting is off by default for the `bedrock-invoke` and `vertex-raw-predict` formats.

- **Replies stream:** turn off buffering in the model gateway, or turn off streaming if that isn't possible. Buffering that holds a reply past `limits.stream_idle_timeout` (5 minutes by default) makes the server retry until the turn fails, and each attempt might be billed.
- **Replies don't stream:** raise the read timeouts of the gateway and its proxies to match `limits.model_call_timeout` (20 minutes by default).